A model gateway can receive the wrong credential from a self-hosted Claude Managed Agents server on the default `anthropic` provider: the API key arrives where the gateway's token was intended. The cause is a leftover `ANTHROPIC_API_KEY`. Look for it in the `.env` file of a Docker Compose install, or in the Kubernetes Secret `cma-server-upstream` (named differently if `earlierNames: true` is in the server values file). Delete it as part of the change that sets `ANTHROPIC_AUTH_TOKEN`.